A listener in the Claude Agent SDK email-agent demo (anthropics/claude-agent-sdk-demos) that wants a typed answer from Claude supplies two required things: the prompt text and a JSON schema describing the response. It may also pick a model with `"opus"`, `"sonnet"` or `"haiku"`. The result resolves as `Promise<T>`. This TypeScript method on `ListenerContext` is `callAgent`, which the finance example treats as available once implemented:

```typescript
const analysis = await context.callAgent({
  prompt: "Is this a finance email?",
  schema: {
    type: "object",
    properties: { isFinance: { type: "boolean" } }
  },
  model: "haiku"
});
```